**If agents and people are both editing our Webflow site, I assume there's a record of who changed what and some way to gate updates. Is that correct?**

Yes. Webflow offers what it calls agent controls, which let a team set roles, approvals, page branches, and staging. Webflow's Claude Marketplace listing says these controls keep updates on-brand whether a human or an agent makes them. It also says every change is traceable in the audit log, which is the record you are asking about.